`/mcp` is the Claude Code command used to confirm the Asana plugin's connection. Once the `asana` MCP server has been added, Claude Code opens the browser for Asana consent the next time that server is used, and the user approves the request. After that, the check is:

```
/mcp
```

The output should show `asana` listed as **connected**.